**Correct refusal test for Managed Agents: one field or two?**

*Writing an "is this turn refused" check for Managed Agents. Which field is authoritative?*

Use two fields, joined with OR. When a turn is refused, it ends and the session emits a `session.status_idle` event. Treat the turn as refused if `stop_details.type` on that event is `"refusal"`, or if `stop_reason.type` is `"refusal"`. One match is enough, so don't require both.

Each field can miss a refusal when read alone. A refused turn may report `stop_reason.type` as `"end_turn"`, and a refused turn may also have `stop_details` set to `null`. Because of that possible `null`, confirm that `stop_details` is present before you read its `type`. Streaming refusal support for Managed Agents is in beta on the Claude API and Claude Platform on AWS.